An outsourced accountant is closing the quarter and has to book entries that bring a client's digital assets to their market value. She wants to know which export to run and when.

The tres-report-advisor catalog in the TRES Finance plugin for Claude Code points to the TRES Finance Revaluation report (`REEVALUATION`) and says to generate it at period-end for mark-to-market journal entries. The report supports both US GAAP and IFRS standards, and it includes an Accounting Standard column alongside Cost Basis ($), Fair Market Value ($), Unrealized Gain/Loss ($), Impairment ($) and Impairment Recovery ($).

Beyond period-end mark-to-market, the catalog lists three use cases tied to specific standards: impairment testing (ASC 350), fair value reporting (ASU 2023-08) and the IFRS revaluation model (IAS 38).